The owner of a small importing business in Manchester wants to respond to a regulator but has no lawyer to review what he would say. The `comments` skill in the regulatory-legal plugin, from Anthropic's claude-for-legal repository, asks non-lawyers about attorney review before a "filing" decision, and it includes a pointer for people in his position. The skill describes the professional regulator's referral service as the fastest starting point for finding a lawyer. In England & Wales, that means the SRA or the Bar Standards Board. In the US it is the state bar. For Scotland, Northern Ireland, Ireland, Canada and Australia, the skill names the Law Society. Users elsewhere are directed to their jurisdiction's equivalent body.